**Design note: who should hold a key that can change Claude Tag Bundle plugins**

A Claude Tag Bundle gives Claude tools in the Slack channels and workspaces that it's attached to, and it can load plugins into Claude's sessions there. The Claude Tag API, which is in beta (header `experimental-claude-tag-2026-10-21`) and open only to Claude Enterprise organizations, exposes a Bundle's plugin list through the Bundle plugins endpoints. The API reference files them under `organization/claude_tag/bundles/plugins`, and they offer two operations: get the list and update it.

*How scopes divide the work.* An Enterprise Admin API key uses `read:claude_tag` to read a Bundle's plugins, `read:plugins` to look up the organization's plugin IDs, and `write:claude_tag` to change the list. For the add itself, only the last one matters. A key with `write:claude_tag` and nothing else is sufficient to put a plugin into a Bundle.

*Why that scope is sensitive.* Plugins aren't passive settings. Once added, a plugin's hooks and MCP servers run in the sessions that use the Bundle. Whoever holds a `write:claude_tag` key can therefore introduce code into Claude's sessions.

*Decision.* Keep the group of people and systems that hold such a key small. Leaving the two read scopes off a key is no safeguard against additions, because adding doesn't depend on them. A job that only reports which plugins a Bundle holds can work with `read:claude_tag` and has no need for write access.

*Visibility.* A change to a Bundle's plugins records a Claude Tag Activity Feed event, so a team that wants to see that a plugin list changed can look for that event. The event is a record of the change. Limiting key holders is what controls who can make one.